No thinking summary shows up while a thinking block is still in progress on Claude Sonnet 5.6 or Claude Opus 5.6, even though the Claude API response is streamed. The summary is delivered once its block finishes. This timing applies to summarized thinking, enabled with `"display": "summarized"`. In this Python SDK example, the summary prints at that point:

```python
with client.messages.stream(
    model="claude-opus-5-6",
    max_tokens=64000,
    thinking={"type": "adaptive", "display": "summarized"},
    messages=[{"role": "user", "content": "Analyze this problem"}]
) as stream:
    for event in stream:
        if event.type == "content_block_delta" and event.delta.type == "thinking_delta":
            print(event.delta.thinking, end="", flush=True)
```